The Meeting Prep Agent (`meeting-prep-agent`) is an agent in Anthropic's GitHub repository anthropics/financial-services that produces a briefing pack before every client meeting. Its directory, `managed-agent-cookbooks/meeting-prep-agent`, is the Managed Agent cookbook for `POST /v1/agents`, meaning the template used to deploy it as a Claude Managed Agent. The cookbook has the same source as the `meeting-prep-agent` Cowork plugin.